Priya runs a small translation agency that uses a third-party subtitling app built on Claude. The app's setup screen asks her to paste in an API key so her company pays for its own Claude usage, and she would rather not hand that key to anyone.

Linked billing fits this case. It is a Claude Console feature that lets an administrator, meaning a member with the Admin or Billing role, link the Claude Console organization to an app. The agency then pays Anthropic directly for the Claude usage in that app, and no API key is ever shared.

Priya should first check whether the subtitling app supports it. Linked billing is in beta, and not every app offers it yet. If hers does, the app has a button for linking a Claude organization, and an Admin or Billing member approves the connection.